Whether a workspace points at your bucket today or only did so in the past decides which of two statuses you see in the Enterprise Frontier Safeguards (EFS) beta. With at least one workspace set to use it, the Claude Console says Active and the Admin API's External Storage record says `active`, possibly ahead of the first object. After the last workspace leaves, you still have to retain both the bucket and Anthropic's access. That state reads Draining in the Console and `draining` in the API.